**Starting over when a resumption token cannot be used**

Sometimes the beta Claude Messages API cannot carry a request forward from the value in `resumption.token`, and it responds with HTTP status 400. The client can begin a fresh turn by dropping both the token and the blocks it appended; for a request on a Thread, the step is creating another Thread. The `error.details.error_code` in this case reads `resumption_token_unusable`.